**Claude Skills support in Claude Code**

Claude Skills became supported in Claude Code with version 2.0.20, which was released on October 16, 2025. Adding that support was the single change listed for 2.0.20. To see whether an installation is at that version or a later one, print the installed version number:

```
claude --version
```